A game studio's coding agent, written in Python with the Claude SDK, has been refactoring level scripts for hours. The developer's dashboard plots `input_tokens` as "prompt size" and shows only 4K, so he suspects the conversation history got lost.

With prompt caching on the Claude API, that field means something narrower. In the response's `usage` object, `input_tokens` is the uncached remainder only, the part processed at full price. The rest of his long history was served from cache. The full prompt size is the sum of three fields: uncached tokens, tokens written to cache and tokens read from cache.

```python
total_prompt_tokens = (
    response.usage.input_tokens
    + response.usage.cache_creation_input_tokens
    + response.usage.cache_read_input_tokens
)
```

The dashboard should plot this total, because the single field understates the prompt whenever the cache is being written or read.